Vercel's eve, a framework for building agents, was described by the company's Chief of Software, Andrew Qu, in terms of four things that make up an agent. They are tools, the initial system instructions, skills, and channels. Qu defined channels as the interfaces for communicating with the agent. He gave this four-part breakdown in a Q&A with Anthropic, where he also named skills as a core piece of eve.